**`--no-recreate` scale-up and the original tunnel client**

This command adds a second tunnel client during a Docker Compose connect token switch on a Claude Enterprise MCP tunnel:

```bash
docker compose up -d --no-deps --no-recreate --scale tunnel-client=2 tunnel-client
```

If the added client fails, the install stays online, because the original client keeps serving. That holds only until the original restarts. A tunnel client reads its token at startup, and by this stage the switch has overwritten `data/connect-token`. A restarted original client therefore picks up the new token instead of the one it had been using.